Connectors are how Claude works directly with a person's systems in the Claude Cowork week-ahead prep workflow. The setup step is to add one connector for each tool that Claude should use when it gathers meeting context. Claude is more powerful with this direct access, and the person setting it up stays in control of the permissions and access.